The session's `budget` is the only lever for resuming a Claude Managed Agents session paused with `stop_reason: budget_reached`. Events sent to `POST /v1/sessions/{id}/events` cannot restart it, whatever their type. Update the budget on the session instead. Once the platform accepts the update, the paused work resumes automatically, with no follow-up event needed to set it going.